"How many patients do we need to enroll?" a biostatistician is asked by a team planning a drug trial. Their draft lists five goals with no ranking, and he cannot start calculating until he knows which one matters most.

The NIH/FDA clinical protocol template, included in the clinical-trial-protocol skill of the anthropics/healthcare repository, explains why the ranking comes first. It states that "The primary objective is the main question" and that this objective generally drives statistical planning for the trial. Its example of such planning is calculating the sample size to provide the appropriate power for statistical testing.

He sends the draft back and asks the team to name one goal as the trial's main question and enter it in the Primary row of the Objectives and Endpoints table. The sample size calculation then follows from that objective.